**`prependPlugins` must name the built-in guard**

`prependPlugins` is a Claude Code managed setting that lists mods (plugins that run code inside Claude Code) to run before users' mods. An administrator who sets it has to include the built-in guard, `sec-default@builtin`, in the list to keep that policy mod loading:

```json
{
  "prependPlugins": ["acme-guard@acme-tools", "sec-default@builtin"]
}
```

The guard's options, `allowManagedModsOnly` and `allowModsToOverrideDenyRules`, depend on the guard being present. Where it doesn't load, no option applies.